**I'm implementing console and network reading, plus running JavaScript. Do those need wrapper objects like `navigate` does?**

Plain strings are enough. Six members of a browser toolset driver (beta in Anthropic's Python and TypeScript SDKs) return a string, and Claude reads that string directly:

- `read_page`
- `get_page_text`
- `find`
- `read_console`
- `read_network`
- `javascript_exec`

A member here means one browser action that your subclass of `BetaAbstractBrowserToolset20260801` implements. If there is nothing to report, say a console with no entries, you can return an empty string. Claude then reads `(empty)` in place of it, so you don't have to supply a placeholder.